Marcus replaced a secret value in his agent deployment's Terraform configuration, and Terraform did not pick up the change. He had chosen the kind of argument that stays out of state files, and now he cannot get the new value sent.

He is using a write-only argument of `anthropic_beta_deployment`, the Anthropic Terraform provider's resource for a configured instance of an agent. Write-only arguments are never stored in Terraform state or shown in plan output, and setting one needs Terraform 1.11 or later.

Terraform cannot see when a write-only value changes, so editing the value alone is not enough. Each such argument has a companion whose name ends in `_wo_version`. To send a new value, Marcus updates the write-only argument and also changes its `_wo_version` companion before he applies.